An IT help desk tool in Go already calls Claude through `client.Messages.New`. The team has an MCP server at a URL that offers ticket tools, and the developer wants Claude to use it. He is looking for where the server goes in the request.

The fit is the MCP Connector on the Claude API, which is in beta. In the Anthropic Go SDK it is used through `client.Beta.Messages.New` with `anthropic.BetaMessageNewParams` and a beta flag:

```go
response, err := client.Beta.Messages.New(ctx, anthropic.BetaMessageNewParams{
    Model:     "claude-opus-5-6",
    MaxTokens: 16000,
    Betas:     []anthropic.AnthropicBeta{anthropic.AnthropicBetaMCPClient2025_11_20},
    MCPServers: []anthropic.BetaRequestMCPServerURLDefinitionParam{
        {URL: "https://mcp.example.com/mcp", Name: "my-server"},
    },
    Tools: []anthropic.BetaToolUnionParam{
        {OfMCPToolset: &anthropic.BetaMCPToolsetParam{MCPServerName: "my-server"}},
    },
    Messages: []anthropic.BetaMessageParam{
        anthropic.NewBetaUserMessage(anthropic.NewBetaTextBlock("List my open tickets")),
    },
})
```

He moves this call to the beta client, sets `AnthropicBetaMCPClient2025_11_20` in `Betas`, and supplies both the server entry and a toolset naming it.